**Who pays for a Claude Tag request**

The place where a Slack request is made decides how Claude Tag (Claude in a team's Slack) bills it. A user with a connected Claude account who messages Claude one-to-one is charged against their own seat, in the same way as their other claude.ai usage. A request in a channel or a group DM is paid by the organization instead. That shared money is the organization's usage balance, and the monthly cap on what Claude Tag may take from it is the spend limit.